# Reference: Slash Command Changes in Claude Code 2.1.101 to 2.1.108

Slash commands are the instructions beginning with `/` that are used inside a Claude Code session. The table lists commands that were added, aliased or changed across three releases.

| Command | Release | Change |
|---|---|---|
| `/team-onboarding` | 2.1.101 | New command that generates a teammate ramp-up guide from your local Claude Code usage |
| `/proactive` | 2.1.105 | Became an alias for `/loop` |
| `/doctor` | 2.1.105 | Layout gained status icons, and `f` has Claude fix the reported issues |
| `/recap` | 2.1.108 | Manually invokes the new recap feature |
| `/undo` | 2.1.108 | Became an alias for `/rewind` |
| `/model` | 2.1.108 | Warns before a mid-conversation model switch |

## Notes

An alias is a second name for an existing command, so `/proactive` stands for `/loop` and `/undo` stands for `/rewind`.

Recap supplies context on returning to a session, and its settings are in `/config`. For users with telemetry disabled, 2.1.108 allowed forcing it with `CLAUDE_CODE_ENABLE_AWAY_SUMMARY`; 2.1.110 later enabled it for them.

The reason behind the `/model` warning is that the response after a switch re-reads the full history uncached. A related startup warning from 2.1.108 appears when `DISABLE_PROMPT_CACHING*` environment variables have turned prompt caching off.

Release 2.1.108 also changed who can run built-in commands. Through the Skill tool, Claude Code lets the model discover and invoke built-in slash commands like `/init`, `/review` and `/security-review`.